`thinking: {"type": "disabled"}` turns off thinking on Claude Haiku 5.5, where it is otherwise on by default and counts toward `max_tokens`. The setting is accepted only when effort, the parameter for token spending, is `high` or lower. Combined with `xhigh` or `max`, it returns a 400 error, so those levels need the `thinking` field omitted or set to `{"type": "adaptive"}`. Lowering effort is the other way to get less thinking. These Messages API fields form a valid pair:

```json
"thinking": {"type": "disabled"},
"output_config": {"effort": "high"}
```